**A new MCP token for a vault that already exists**

Say a team on Claude Managed Agents (beta) connects one more MCP server and wants its static bearer token kept in the vault it already uses for Anthropic-managed secrets. The token becomes a credential, one individual secret in that vault. Adding it means sending `POST /v1/vaults/{vault_id}/credentials`, the CreateCredential operation. Afterwards, the team can list what the vault holds by switching the method to `GET` on the unchanged path, which runs ListCredentials.

```
POST /v1/vaults/{vault_id}/credentials
GET  /v1/vaults/{vault_id}/credentials
```